**What goes into the next request after a tool runs**

Once an application has run a tool for Claude, it builds a follow-up Claude API request, and the question is what to include from Claude's last response. If that response held reasoning blocks, they travel back unchanged in the assistant message that they came from. Placing one in a `user` message fails with a 400 error:

```text
messages.{i}.content: thinking blocks may only be in `assistant` messages
```

This send-back step is part of thinking with tool use, a supported combination of the two features.